To have a case's source document appear ahead of the first user turn when an eval of a Claude app is read in the claude-api skill's full viewer, the runner describes the file on the case's `results.jsonl` row. The description gives the file type, a path measured from the flow root (the directory holding the eval's results), and optionally a short label. Those three pieces are `kind`, `ref` and `alt`, and together they form one attachment entry:

```json
"attachments": [{"kind":"pdf","ref":"baseline/inputs/case_3.pdf","alt":"source doc"}]
```

The lite report does not render the file.